A speechwriting service wants a dashboard tile that counts how often its planning model's guidance gets cut short. The first version guesses by checking whether the guidance ends in a period.

No guessing is needed with the Claude API's advisor tool (beta, type `advisor_20260301`), in which an executor model drafts the speech and consults an advisor model for strategy. The tool definition's `max_tokens` field bounds the advisor's thinking plus text on each call. When a call reaches that cap, two things happen:

1. The advisor result block carries `stop_reason: "max_tokens"`.
2. A truncation note is appended to the advice that the executor sees.

The dashboard should count result blocks with that `stop_reason`. The service needs no code of its own to tell the executor that the advice was incomplete, because the note already says so. If the count runs high, the team can raise `max_tokens` in the tool definition.